**`CLAUDE_CODE_TOOL_MEMORY_LIMIT` in Claude Code**

`CLAUDE_CODE_TOOL_MEMORY_LIMIT` caps the memory available to Bash and PowerShell tool commands in Claude Code on Linux and WSL. It requires v2.1.233 or later, and from v2.1.246 it also covers Monitor tool commands. Write the size in plain digits: a bare number means bytes, and `K`, `M`, `G`, or `T` can follow as a suffix. The values `0` and `off` disable the cap. After the first process that Claude Code starts has turned the cap on or off, a changed value waits until the next launch of `claude`.

```bash
export CLAUDE_CODE_TOOL_MEMORY_LIMIT="4G"
claude
```